**Q: Looking through the Zoom Phone SMS endpoints, it seems that only one of them sends anything and the rest just read. Have I got that right?**

Yes. The Zoom Phone API reference in the partner-built Zoom plugin (anthropics/knowledge-work-plugins) groups endpoints by tag, and the SMS tag has seven operations. Six of them use `GET`. The single exception is the call that posts an SMS message, whose operation ID is `postSmsMessage`:

```
POST https://api.zoom.us/v2/phone/sms/messages
```

The six `GET` operations retrieve account sessions, session details, a message by ID and a user's sessions, sync SMS by session ID, and list a user's sessions in descending order. SMS Campaign and SMS Consent are separate tags and are not counted among the seven.